# Professor digital twins and the tutoring gap

Praxis AI is a small education company based in North America and led by CEO David James Clarke IV. It builds "digital twins" of professors: AI-powered virtual teaching assistants that run on Claude in Amazon Bedrock. These assistants give higher-education students personalized help at any hour, and they are meant to lighten the load on faculty as well.

Clarke explains the product through an argument about tutoring. In Anthropic's case study on Praxis, he said: "There's a clear link between a student's access to tutoring and a student's success. Students with tutors graduate faster and get better jobs." He saw two obstacles. Professors are stretched thin, and private tutors cost more than some students can pay. Praxis set out, in his words, "to make that level of personalized guidance available to everyone."

A digital twin addresses the shortage of faculty time by taking over repetitive queries. Clarke said this frees professors to concentrate on high-value interactions with their students, and he reported time savings for faculty of up to 70%. That figure is an upper bound from Praxis's own observations.

One course shows the volume involved. At a university that the case study does not name, the digital twin of a social sciences professor answered 2,000 student questions each week. The case study links that support to a rise in the average grade from a C to a B.